`claude --version` is the command that verifies a Claude Code CLI installation. After the installer finishes, open a new terminal window and run it there:

```bash
claude --version
```

A working installation responds with a version number. If the terminal instead reports `command not found` or `not recognized` for `claude`, the next step is to verify your PATH.